**What the `tools` parameter is for**

The `tools` parameter of the Claude API holds definitions of tools the model may use, and it serves two kinds of workflow. The first is running client-side tools and functions: the model produces an input, and your code executes the function with it. The second is broader. Because a client tool's `input_schema` describes the JSON shape of the `input` the model writes in `tool_use` blocks, tools are also useful whenever you want the model's output in a particular JSON structure.